**I'm a bit nervous about letting Claude change my schema. With the Neon connector, I've heard a migration can be tried on a separate branch first. Is that right?**

That's right. The Neon connector in the Claude marketplace can apply a database migration on a temporary branch before committing it. The order is what matters here: the change goes onto the temporary branch first, and the commit is a later step. Among the tools on the connector's listing are `complete_database_migration` and `compare_database_schema`. The listing also advises that you always review and authorize actions before they are executed, and that advice covers migrations as much as any other action.